A freelance developer connecting a client's project tracker notices that the remote service refuses requests for different reasons: a mistyped ID, missing access, or too many calls. She wants each refusal explained in words.

The `_handle_api_error` example in the mcp-builder skill's Python MCP Server Implementation Guide (Anthropic's anthropics/skills repository) does this for an `httpx.HTTPStatusError`, by checking the response's status code:

```python
if isinstance(e, httpx.HTTPStatusError):
    if e.response.status_code == 404:
        return "Error: Resource not found. Please check the ID is correct."
    elif e.response.status_code == 403:
        return "Error: Permission denied. You don't have access to this resource."
    elif e.response.status_code == 429:
        return "Error: Rate limit exceeded. Please wait before making more requests."
    return f"Error: API request failed with status {e.response.status_code}"
```

Status 404 covers the wrong ID, 403 the missing permission and 429 the rate limit. Any other status produces the general failure message followed by the code. The guide's aim is clear, actionable messages.